Admin permissions are a part of custom roles on Claude Enterprise plans, alongside capabilities and connector permissions. They open specific administrative areas, such as billing or privacy, to a member without making that member an Owner. You set them on the Permissions tab of the role editor. They take effect only for members whose role is set to "Custom." Anyone with the User, Admin, Owner, or Primary Owner role simply keeps the access that built-in role provides.